**An accounts agent that can send money**

A bookkeeping product uses Claude Managed Agents to reconcile invoices and pay suppliers, with a manager approving each payment. Reconciliation is slow, so the developer wants the agent to answer questions during it.

Async tools fits that goal. It is a beta feature on select models, turned on by setting `async_tools` to `{"type": "enabled"}` when the session is created. In such a session, the agent writes scripts that call its tools while it carries on, and halting the agent usually leaves those scripts open.

Anthropic provides guidance titled "Use async tools safely" and advises reading it before you build. It matters most when a tool takes a risky step, such as a deploy or a payment, and it is also intended for teams that rely on approvals. This product both pays suppliers and depends on a manager's sign-off, so the developer reads it before writing the client.